To accept traffic and to reach its decider (the separate process that rules on each request), the standalone proxy in Anthropic's Sandbox Runtime (srt) relies on file descriptors that the host has already opened and passed down. The host binds a TCP socket, or a unix socket in a directory that only it can reach, and `srt-proxy` accepts on it through `--listen-fd <fd>`. The decider link comes either as one bidirectional socket, `--decider-fd <fd>`, or as a pair of pipes: decider-to-proxy on `--decider-in <fd>` and proxy-to-decider on `--decider-out <fd>`.

```sh
# fd 4: listening socket, fd 5: decider socket
srt-proxy --listen-fd 4 --decider-fd 5
```